A queue of unrelated tasks that all begin with the same system prompt gains little from automatic prompt caching on the Claude API, since automatic caching spreads its cost over a single conversation only. To reuse the shared text across tasks, place an explicit `cache_control` breakpoint on it. Anthropic's cookbook did this with a single marker on the static system prefix and saw per-task cost fall by about half. Explicit markers also fit prompts whose prefix layers are updated on different schedules.